**Design note: reading long conversations in the Claude Code chat panel**

A long turn in the Claude Code VS Code extension produces a lot of material in the chat panel. Several appearance settings decide how much of it you see and where the view rests. Each version named here is the minimum extension version.

*Detail.* `claudeCode.focusView` arrived in v2.1.221 and is off by default. When enabled, it folds tool calls, tool results, and thinking into rows that you can expand. On v2.1.225 or later it makes one exception: Claude's most recent to-do list remains on screen.

*Position.* Two settings deal with scrolling, and both default to `true`. `claudeCode.scrollToBottomOnSend` (v2.1.275) jumps to the end of the conversation each time you send a message. A reader who sends a follow-up while studying an earlier reply can turn it off, and the conversation then holds its place. `claudeCode.pinPrompt` (v2.1.330) fixes your own message at the top as you scroll through Claude's answer, so the question stays beside the reply.

*Time.* `claudeCode.showMessageTimestamps` (v2.1.284, default `true`) displays when each message was sent. The presentation depends on the New Look setting, which changes the panel's design: with New Look on, most timestamps show only when you hover.

*Context.* The context indicator is tied to a percentage. `claudeCode.contextUsageThreshold` (v2.1.330) holds that number, `50` by default, and the indicator appears once context usage goes above it. A lower value brings the indicator up earlier in a conversation, and a higher one delays it.